**`AnthropicBackend.apiKey()` and other `Optional` getters in Java SDK v3**

`apiKey()` and `authToken()` on `AnthropicBackend` return an `Optional<String>` in v3 of the Claude API Java SDK. In v2 each returned a `String` that was `null` when the backend had no credential of that kind. Other getters now return an `Optional` as well: `apiKey()` and `awsCredentialsProvider()` on `BedrockBackend`, `filename()` and `mimeType()` on `McpResourceFile`, `detail()` on `CredentialSource`, and `body()` on `HttpRequest`.

```java
// Before
String apiKey = backend.apiKey();
if (apiKey != null) {}

// After
Optional<String> apiKey = backend.apiKey();
if (apiKey.isPresent()) {}
```